A session budget belongs on any Claude Managed Agents (beta) session whose agent has dynamic workflows on. Dynamic workflows let the agent write a program that runs many agents in phases, and the server executes it in the background as a workflow run. Each agent taking part in that run uses tokens, which is the reason for setting the budget. The budget's amount is given in cents, so "500" means $5.